The help-desk lead at a farm-management advisor reads "Unlinked" in the Claude Console, while the engineer's logs say `disconnected` for one farm and `not_connected` for another. They need a shared vocabulary for their runbook.

Claude Platform OAuth (beta) describes a user profile, the app's record for one customer, with three link statuses. Each Console label matches a value of `connection_status.type` from `GET /v1/user_profiles/{id}`:

| Console | API value | Meaning |
| --- | --- | --- |
| **Linked** | `connected` | A connection to the app is active |
| **Unlinked** | `disconnected` | The profile was linked, and its connections have ended |
| **Not linked** | `not_connected` | The profile has never been linked to the app |

So the first farm was once linked, and the second never was. The runbook should also note that only members with the Admin role see these statuses and **Unlink** in the Console.